`/vendor-ai-review`, a skill in the ai-governance-legal plugin of anthropics/claude-for-legal, lists common conflicts between a company's AI policy and a vendor's AI terms. The first concerns training: the company's policy prohibits the vendor from training on company data, yet the vendor's terms permit such training by default. The remedy that the skill gives is contractual. The contract needs either an explicit prohibition on training or a confirmation of the opt-out.